**Q: I found examples/run1-toml/RULEBOOK.md while browsing anthropics/code-migration-kit-with-claude-code on GitHub. Is this a demo I can run?**

It isn't runnable. The file is titled "Translation Rulebook — Python (toml 0.10.2) → TypeScript", and it is a preserved run artifact from the kit's first dogfood run, meaning the first time the kit was tried on a real migration. That run migrated toml 0.10.2, an MIT-licensed PyPI package by uiri and contributors, which was analyzed but never vendored into the repository. The README for the run1-toml folder says that its contents are run artifacts, "not runnable demos". Read the rulebook as a record of the rules that translating agents followed during that port.